**When to register the tracer provider for the Anthropic SDK**

The tracer provider, which is the OpenTelemetry object responsible for creating spans and passing them to an exporter, has an ordering requirement when it is used with the Anthropic SDK. Your application must register it before the first SDK call that you want to trace. Put the registration ahead of that call in your code, so that the SDK can use the provider when it sends the request to Claude.